**Is there real evidence that per-model prompts break things between Claude Sonnet 5.5 and Claude Opus 5.5, or is it theory?**

It was observed on 2026-12-16 on the Claude API, with each model given its own fixed prompt or tool set and `prefix_mismatch_behavior` in `"error"` mode. Moving a conversation from Claude Sonnet 5.5 to Claude Opus 5.5 returned a 400 at the switch itself. Going from Opus 5.5 to Sonnet 5.5 and back returned a 400 on the return leg. In both runs, the thinking block that failed was the one Sonnet 5.5 had produced.

With `"drop_block"` mode, only the other model's blocks are dropped. To avoid both outcomes, send these two models the same `system` and `tools`.